Teen-related launches fall under a different regime, with different calibration, from launches involving children, according to one agent file in Anthropic's claude-for-legal repository. For that reason a ticket mentioning "teen", "minor", "13-17", "age-appropriate" or "student" points to a teen / age-appropriate-design review, whereas one mentioning "under 13", "children" or "COPPA" points to a children's privacy review. The agent that applies these two keyword groups is launch-watcher, part of the Product Counsel Plugin.